# Worked example: shipping a Claude Code plugin on version 2.1.91

Suppose a developer maintains a Claude Code plugin for a team that works with databases. Several changes in 2.1.90 and 2.1.91 affect the design.

**Bundling a helper program.** The developer has an executable that the plugin needs. Since 2.1.91, a plugin can ship executables under `bin/`, and they can be invoked as bare commands from the Bash tool. The helper goes in that directory.

**Returning a large schema.** The team also uses an MCP server, a source of extra tools, whose results include whole database schemas. Version 2.1.91 added an override for MCP tool result persistence through this annotation:

```
_meta["anthropic/maxResultSizeChars"]
```

It accepts up to 500K, which allows larger results to pass through without truncation.

**Allowing for a stricter setting.** Some users may have `disableSkillShellExecution` enabled, a setting introduced in 2.1.91. For them, inline shell execution is disabled in skills, custom slash commands and plugin commands, so the developer checks which plugin commands depend on it.

**Sharing a starter prompt.** The developer writes a deep link beginning with `claude-cli://open?q=`. As of 2.1.91, such links support multi-line prompts, because encoded newlines (`%0A`) are no longer rejected.

**Supporting offline colleagues.** Teammates without a network can set `CLAUDE_CODE_PLUGIN_KEEP_MARKETPLACE_ON_FAILURE`, available since 2.1.90, so that the existing marketplace cache is kept when `git pull` fails.